Screenwriters brainstorm with a plotting assistant for dozens of exchanges, and every request resends the whole discussion. To limit the repeated work, the developer has considered deleting the oldest exchanges, which would cost the writers their early ideas.

Prompt caching on the Claude API lets the history stay. For multi-turn conversations, the breakpoint (a `cache_control` marker) belongs on the last content block of the most recently appended turn:

```json
// Last content block of the last user turn
messages[-1].content[-1].cache_control = {"type": "ephemeral"}
```

The next request starts with the same history and adds to it, so it reuses the entire prior conversation as its cached prefix. Caching is a prefix match, which means the earlier turns have to go out unchanged. Deleting or rewriting an old exchange alters the prefix and invalidates everything after that point.